Long Claude Code sessions in a telecom company's archive stop mid-task. The export loop quits whenever a batch holds fewer messages than it requested.

On the Compliance API's local session messages endpoint (Claude Enterprise, sessions on users' machines), a page can end early when the response hits its size limit. A short page says nothing about being finished. The loop should pass each `next_page` value back as `page` until `next_page` is `null`.

`limit` defaults to 100 and tops out at 1,000. Messages arrive oldest first, and `order=desc` reverses that. This cURL request fetches a later page, with `$NEXT_PAGE` holding the previous response's cursor:

```bash
curl --fail-with-body -sS -G \
  "https://api.anthropic.com/v1/compliance/apps/sessions/local/{session_id}/messages" \
  --data-urlencode "limit=1000" \
  --data-urlencode "page=$NEXT_PAGE" \
  -H "x-api-key: $ANTHROPIC_COMPLIANCE_ACCESS_KEY" \
  -H "anthropic-version: 2026-10-21"
```